# Design note: attributing Claude Code spend behind a Claude apps gateway

**Context.** Our developers reach Claude Code through a Claude apps gateway, and we want spend divided by team. The first idea was to group usage by claude.ai Project with the `attributionProject` setting.

**Constraint.** Usage reports can't show Claude apps gateway usage by Project. Claude Code sends a Project to Anthropic only when it uses the Anthropic API provider itself, which excludes gateway sessions.

**Decision.** We use billing groups. Once the administrator has set `admin.billing_group_tag`, each developer sets `attributionProject` to one of their identity provider (IdP) groups, and their spend is logged under that billing group. For someone in a group named `platform-eng`:

```json ~/.claude/settings.json
{
  "attributionProject": "platform-eng"
}
```

Both the gateway and the developer's machine must run v2.1.327 or later.

**Behavior to expect.**

- A group name is acceptable here because Claude Code skips the Project ID check in a gateway session.
- Setting `CLAUDE_CODE_ATTRIBUTION_HEADER` to `0` doesn't withhold the value from the gateway, which gets it regardless.
- The gateway strips the value before forwarding the request.

**If a team leaves the gateway.** Developers who sign in with claude.ai accounts and use the Anthropic API directly could be reported by Project instead, on a Claude Enterprise plan that is eligible for Project tags. Those figures would be self-reported, since developers can choose the Project and Anthropic makes no check that the work fits it. A developer whose session names a Project that they can't open in claude.ai might have usage reported without any Project.